An IT administrator at an architecture firm keeps an inventory of the office's software, with a note beside each tool saying which outside address it talks to. A project lead has asked to link Claude to the firm's shared workspace, and the administrator needs to fill in that column.

The tool in question is the ActVox plugin in the Claude marketplace, which lets a user read and update a shared ActVox workspace from Claude. Among the items its listing shows as included is a connector named ActVox, the piece that links Claude to the ActVox service. That connector connects to `api.actvox.com`, which is the address the administrator records. The listing adds that the plugin works with pages, tables, comments, files and assigned tasks under the permissions a user grants when signing in.